**How to Invoke Each Skill in the Intercom Plugin for Claude Code**

The Intercom plugin connects an Intercom workspace to Claude Code. Its skills start in two ways: one responds to ordinary questions, and the other two are called with slash commands. All workspace data comes through Intercom's MCP server on a read-only basis, so these steps retrieve Intercom data without changing it.

**To analyze support data,** ask about your Intercom data in natural language. The Intercom Analysis skill triggers by itself. The plugin's marketplace listing suggests two prompts to try:

- "What are the top support themes this week?"
- "Search Intercom for conversations about billing errors."

**To profile one customer,** run the Customer 360 command followed by an email address. The listing's sample is:

```
/intercom:customer-360 jane@example.com
```

Customer 360 gathers contact info, conversation history, key themes and outstanding items, and presents them as a full customer profile in a single view.

**To add the Intercom Messenger chat widget to an app,** run the Install Messenger command followed by the framework you use. For React, the command is:

```
/intercom:install-messenger react
```

This scaffolds a secure Messenger integration for the framework named in the command. The supported options include React, Next.js, Vue, Angular, Node.js, Python, PHP and Ruby, and the listing says that more are supported beyond these.